**Where does `addTool(GetWeather.class)` live in the Anthropic Java SDK?**

*I've written my tool class, `GetWeather`. Which builder and which client call go with it?*

The method that accepts a class, `MessageCreateParams.Builder.addTool(Class<T>)`, belongs to the beta `MessageCreateParams`, found in `com.anthropic.models.beta.messages`. Import that version, send the request through `client.beta().messages().create(...)`, and expect a `BetaMessage` in return.

```java
import com.anthropic.client.AnthropicClient;
import com.anthropic.client.okhttp.AnthropicOkHttpClient;
import com.anthropic.models.beta.messages.*;
import com.anthropic.models.messages.Model;

AnthropicClient client = AnthropicOkHttpClient.fromEnv();

MessageCreateParams.Builder createParamsBuilder = MessageCreateParams.builder()
    .model(Model.CLAUDE_OPUS_5_6)
    .maxTokens(2048)
    .addTool(GetWeather.class)
    .addUserMessage("What's the temperature in New York?");

BetaMessage response = client.beta().messages().create(createParamsBuilder.build());
```

Watch the imports: `Model` still comes from `com.anthropic.models.messages`, even though the params class is the beta one. The SDK builds the tool's name and parameter schema from the class you pass.